**Brackets in Claude Code sandbox paths can act as patterns. Does that hit `./app/[user-id]` too?**

No, that entry is purely literal. When a bracketed name has a hyphen whose left-hand character sorts after its right-hand one, as in `[user-id]` or `[post-id]`, Claude Code doesn't treat the brackets as a pattern. In `[user-id]` the hyphen sits between `r` and `i`, and `r` sorts later. So `./app/[user-id]` covers just the directory with precisely that name, in all `sandbox.filesystem` lists and on all platforms.

Compare `./app/[slug]`, which on macOS in any list, and in `denyRead` and `allowRead` on Linux and WSL2, also matches paths like `app/s`.